# Exercise with solution: a monthly Claude bill for 40M input and 2M output tokens

**Problem.** A ticket-tagging job uses 40 million input tokens and 2 million output tokens a month. Estimate its cost at base prices on each of the latest Claude models and on one older model of the same name. Assume equal token counts everywhere and ignore batch discounts and prompt caching.

**Method.** Claude prices are given per MTok, short for million tokens, so $5 / MTok means $5 for each million. Multiply the input rate by 40 and the output rate by 2.

| Model | Input / output per MTok | Month |
| :-- | :-- | :-- |
| Claude Haiku 5.5 | from $0.10 / from $0.50 | from $5 |
| Claude Haiku 4.5 | $1 / $5 | $50 |
| Claude Sonnet 5.6 | $2 / $10 | $100 |
| Claude Sonnet 4.6 | $3 / $15 | $150 |
| Claude Opus 5.6 | $4 / $20 | $200 |
| Claude Opus 4.8 | $5 / $25 | $250 |
| Claude Fable 5.2 | $8 / $40 | $400 |
| Claude Fable 5.1 | $10 / $50 | $500 |

**Discussion.** The Haiku 5.5 rates are "from" prices, so $5 is a starting figure. Haiku 5.5 also has larger limits than Haiku 4.5: a 1M-token context window and 128K max output, against 200K and 64K.

Not every earlier version costs more. Claude Opus 5.5 matches Opus 5.6, and Claude Sonnet 5.5 and Sonnet 5 match Sonnet 5.6. Opus 5, 4.7, 4.6 and 4.5 share the Opus 4.8 rate, and Fable 5 shares the Fable 5.1 rate. Although older models might remain available, new work should default to the latest models where possible.